Finding an old email thread, drafting a follow-up or pulling context from a meeting in Claude Cowork calls for an email and calendar connector: Gmail, or Outlook through M365 (Microsoft 365). Searching channel history and summing up a team's discussion calls for a messaging connector: Slack, or Teams through M365. A connector is Claude's link into a work app, and these two kinds are among the first that most Cowork users enable.